**Q: Does switching models ever change whether a "Yes" feature counts as zero retention under Legacy ZDR?**

It can. A "Yes" in the Claude API feature eligibility tables normally means the feature is fully eligible under that arrangement. For Legacy ZDR (legacy zero data retention), there is one condition: with a Covered Model, "Yes" holds only if your organization qualifies to use that model under Legacy ZDR.

Covered Models require 30-day retention unless you qualify to use them with zero data retention. They are Claude Fable 5.2, 5.1 and 5, Claude Mythos 5.2, 5.1 and 5, and Claude Opus 5.6. So `effort` is rated "Yes", but with Claude Opus 5.6 under Legacy ZDR that rating depends on your organization's eligibility for the model.